**Local session endpoints after a retention change**

The local session endpoints of the Compliance API, which serve Claude Enterprise sessions run on users' machines, react at once when an organization changes its custom conversation retention period: activity older than the current period is no longer returned. Storage follows a separate rule. Every captured message is kept for the period that was in effect at the time of its capture. As a result, lengthening the period afterward does not restore content that has already expired.